The `/deposition-prep` outline template, from the litigation-legal plugin in Anthropic's claude-for-legal repository, has five numbered sections in a set order: background, a good-fact topic, a bad-fact topic, impeachment material, and the pivot fact sequence, which targets the fact the case turns on. An exhibit list, marker discipline and notes for the attorney come after them.

```markdown
## I. Background
## II. [Good fact topic]
## III. [Bad fact topic]
## IV. Impeachment material (use if needed)
## V. [Pivot fact sequence]
## Exhibit list
## Marker discipline
## Notes for the attorney
```